`InputRequiredResult` is a response that a Model Context Protocol (MCP) server MAY give to `resources/read` under the 2026-07-28 specification. It indicates that additional input is needed before the resource can be read, and it follows the multi round-trip requests mechanism. The client then retries the request, including `inputResponses` in the request parameters. If the server provided `requestState`, the client includes that as well.